A procurement lawyer studying how companies share data for training AI wants a recent US federal example of a regulator treating undisclosed sharing as unlawful. The AI Governance Currency Watch, a reference file in Anthropic's AI Governance plugin (anthropics/claude-for-legal), last verified 2026-05-10, offers one among its US federal entries.

The file describes the FTC's §5 theory as expanding and cites *FTC v. Humor Rainbow/OkCupid* (March 2026), which treated undisclosed training-data sharing as a §5 violation. It includes the case because it counts this among the areas of AI law most likely to have moved beyond what model training data reflects. Following the file's instruction, the lawyer should verify the matter against a current source before relying on it in a contract review.